A learning and development manager at a law firm surveys staff each quarter about how they use claude.ai: whether they only chat, or also upload files, build projects and open colleagues' shared work. Few people answer.

On a Claude Enterprise plan, the Claude API's List User Activity endpoint (`GET /v1/organizations/analytics/users`, `read:analytics` key required) reports claude.ai activity per user in `chat_metrics`. In the example response, that object holds twelve counts:

- Messages and conversations: `message_count`, `thinking_message_count`, `distinct_conversation_count`
- Connectors and skills: `connectors_used_count`, `distinct_connectors_used_count`, `distinct_skills_used_count`
- Files, artifacts and projects: `distinct_files_uploaded_count`, `distinct_artifacts_created_count`, `distinct_projects_created_count`, `distinct_projects_used_count`
- Shared items: `distinct_shared_artifacts_viewed_count`, `shared_conversations_viewed_count`

She should also read `chat_cowork_unified_metrics.chat` where it appears, because it holds chat activity recorded while a member had Chat and Cowork unified (Cowork's features inside claude.ai chat) turned on.